A platform engineer wants to adjust the settings of just two desktop actions, typing and waiting, and needs to know how to address each action separately in the configuration.

For `computer_toolset_20260801` in the Claude Messages API, the object that does this is `ComputerToolsetConfigs`, the per-member configuration. A member is one of the individual tools in the toolset, such as `type`, `wait` or `zoom`. The object has one optional field per member tool, and each field is keyed by the member name, which is the same name that the member's `tool_use` blocks carry. Since typing calls show `name: "type"` and waiting calls show `name: "wait"`, the keys to use are `type` and `wait`. The matching override types are `ComputerTypeConfig`, for `type`'s config overrides, and `ComputerWaitConfig`, for `wait`'s.